**Questions and answers: stale labels and cookie banners in policy-monitor**

*How does the policy-monitor skill in the claude-for-legal `privacy-legal` plugin notice that a label or banner is out of date?*
It calls for new fields in the practice profile, the plugin's stored description of the team's positions, recording where each commitment surface lives and when it was last updated. A sweep then compares each surface with the current privacy policy. The skill's template for a flag reads: "Privacy policy updated [date]. App Store label last updated [earlier date] — may not reflect the new data category. CMP last configured [date] — verify cookie purposes match the policy."

*Why does an app store label matter?*
The skill states that Apple App Privacy (the "nutrition label") and Google Data Safety are self-declared and enforceable by the FTC. In its view, a company that changes its privacy policy but not its App Store label has a material, regulator-visible inconsistency. It warns that a clean policy paired with a stale label is "an FTC complaint waiting to happen."

*What should be checked on the label?*
Two things: the date of its last update, and whether its contents agree with the data categories, purposes and sharing in the current policy.

*What is a CMP, and how can it conflict with the policy?*
A consent management platform is the system behind a cookie consent banner, and it promises users specific cookie categories and purposes. The skill's example is a CMP offering "strictly necessary only" while the policy says "we use analytics cookies."

*Have regulators acted on CMP problems?*
The skill says that they have: EU DPAs, meaning data protection authorities, and the FTC have each enforced against misconfigured CMPs.